Dana works at a firm that looks for buildings under financial strain, and she is writing an internal note on what a new real estate plugin for Claude offers her team. At the end of the tool list for Yardi Matrix in the Claude marketplace, she notices a group of names that all start the same way. The Yardi Matrix plugin lists five tools with the prefix "Role_1":

- `Role_1_Distressed_Asset`
- `Role_1_GSE_Loan_Watch`
- `Role_1_Late_Cycle_Construction`
- `Role_1_Low_DSCR_Identifier`
- `Role_1_Maturing_Loans_Next_2yr`

Dana copies the five names into her note exactly as written. They sit in the same plugin as `find_distressed_assets` and `loan_maturity_analysis`, which are listed separately without the prefix.